**Timeline of a grade 9 request in `k12-lesson-differentiation`**

A grade 9 English teacher pastes a lesson and writes only "please differentiate this," with no assessment data attached. For scope, defaults and the teacher plan, the ELA reference of Anthropic's `k12-lesson-differentiation` skill, from the GitHub repository anthropics/k12-teacher-skills, sets out this sequence for Claude.

**Before generating.** No tier scope was given, so rule R8 calls for a single combined question. It asks whether below, at and above grade level are the right three tiers and whether there are specific learner needs, such as English language learner (ELL) levels or Individualized Education Program (IEP) goals. It also says that Universal Design for Learning (UDL) defaults apply otherwise. A teacher who had already specified the scope would get no question, and defaults would be applied silently.

**While designing.** With no oral reading fluency scores, running records, phonics screener results or exit ticket data available, Claude is to design for the most likely below-level profile in the grade band. The bands are K–2, 3–5, and 6–8 and 9–12, and this lesson belongs to the last.

**While writing the teacher plan.** The document `id: teacher_plan` follows an outline in which each `##` heading yields one entry in `sections` and its body supplies the blocks. The standard, misconceptions and exit ticket go in `from_shared` blocks, and bold fields go in `labeled` blocks. The limit is 3 pages, or about 1,200 words rendered, and the tier sections and overview are tightened before the Flexible Grouping, Why this works and Next Steps closers.

**After generating.** For grades 6–12, Claude should request exit ticket results or writing samples revealing where inference or argument structure breaks down. The reference expects such data usually to confirm, not invert, the default assumption of vocabulary and background knowledge gaps.